**Won't my cloud provider reject a model ID that ends in `[1m]`?**

*I'm new to Claude Code, and `claude-opus-4-6[1m]` doesn't look like any ID my provider lists.*

Your provider never sees the suffix. Claude Code reads `[1m]` as a request for the 1 million token context window and strips it off before sending the model ID to the provider.

Two rules apply. First, append `[1m]` only when the underlying model supports 1M context. Second, on Amazon Bedrock, Google Cloud's Agent Platform, or Microsoft Foundry, you get the 1M window by adding the suffix in each variable that names Opus 4.6 or Sonnet 4.6. If `ANTHROPIC_DEFAULT_OPUS_MODEL` names Opus 4.6 and `ANTHROPIC_DEFAULT_SONNET_MODEL` names Sonnet 4.6, each of the two values needs its own `[1m]`.